Agent configuration is one side of the Agent Skills architecture on Claude Platform. It holds the core system prompt, the equipped Skills (for example `bigquery`, `docx` or `nda-review`) and the equipped MCP servers, which connect to remote MCP servers elsewhere on the internet. The other side is the agent's virtual machine, which provides Bash, Python and Node.js. The contents of each Skill directory, such as `skills/pdf/`, live in that machine's file system.